Logging why a request was declined takes more than noting that a refusal happened. The Claude Messages API signals the refusal through a `stop_reason` of `"refusal"`, and it separately identifies which policy category was the trigger. An application finds that category in the response's `stop_details` object, which refusal responses include regardless of which Claude model handled the request.